**Highlighting text with the mouse in Claude Code keeps overwriting my clipboard. Bug or feature?**

Feature. The global config key `copyOnSelect` is a Boolean that defaults to `true`, so in fullscreen rendering or agent view Claude Code copies text to your clipboard as soon as you finish selecting it with the mouse. To stop that, save this in `~/.claude.json`, since the key is ignored in `settings.json`:

```json
{
  "copyOnSelect": false
}
```

Selecting text then leaves your clipboard unchanged, and you copy the selection with a keyboard shortcut. The same option appears in `/config` as **Copy on select** while fullscreen rendering is on.